A developer at a travel booking company is adding a column to a Claude Enterprise admin report that explains where each employee's cap comes from. Her first draft raises an exception for any label it does not recognize.

The Spend Limits API provides the label in the `source` field of each member's row from `GET /v1/organizations/spend_limits/effective`. It names the level that the effective limit, the one applied to the member, resolved from. The listed values are `user` for a per-user override, `seat_tier`, `rbac_group` and `organization`.

Scope types are an open set, meaning values beyond these four may appear. Her code should fall through on an unknown value and keep running. She can map the four known values to friendly wording and show a generic label such as "Other" for anything else, so one unfamiliar row does not stop the report.